A security engineer at a document-search company wants to set up a customer's key in the Claude Console, but the place for managing keys isn't on her screen. The company got access to Anthropic's safeguards program that same morning.

The control she needs is **Encryption keys**, used by platforms that offer Enterprise Frontier Safeguards (EFS) to their customers. If it is missing, she has two things to check. Her account must have the Organization Admin role, and **Organization** must be selected on the **Data retention** page.

Timing decides when to escalate. If **Encryption keys** is still missing a day after the company got access to EFS, she should ask the Anthropic account team or contact support at https://support.claude.com/en/articles/9015913-how-to-get-support. Because access arrived only hours ago, that point hasn't come yet.